The MCP connector gives Claude API users a direct path from the Messages API to MCP servers. MCP stands for Model Context Protocol, an open protocol that standardizes how applications provide context to large language models. Because the connector makes the connection, the developer does not have to build an MCP client. Tool calling is among the features it supports, so tools on an MCP server can be called through the Claude API. The MCP connector is available in beta.